**Decision guide: configuring and reading `anthropic_beta_bedrock_memory_stores`**

These questions come up when using the `anthropic_beta_bedrock_memory_stores` data source, part of the public beta Anthropic Terraform provider, to list memory stores.

**Which arguments must I set?** None are required. You may choose among `betas`, `created_at_gte`, `created_at_lte`, `created_by_me`, `include_archived` and `max_items`, which are the six optional arguments.

**Do I have to list `managed-agents-2026-04-01` in `betas`?** No, that value is always sent in the `anthropic-beta` header. Use the `betas` argument (List of String) when you want to send further values, on top of that one and the provider's own `betas`.

**Do I want every item or a limited number?** For all items, omit `max_items` or give it the value 0. For a ceiling, set this Number to the most items you want fetched:

```hcl
data "anthropic_beta_bedrock_memory_stores" "sample" {
  max_items = 10
}
```

**Which timestamp answers my question?** Each entry in the read-only `items` list has three. Read `created_at` to learn when the store was created and `updated_at` to learn when it was last changed. Read `archived_at` for the time of archiving, which is null if the store hasn't been archived. Keep in mind that archiving also sets `updated_at`, though only the first time.

**Can I treat `resource_arn` as a role ARN?** No. It identifies the memory store itself, not an IAM role. The value never changes, and a store created without one shows null.